**Worked example: an agent investigates a failing data notebook in Claude Managed Agents**

A data team asks an agent built on Claude Managed Agents to find out why an analysis notebook fails and to record the findings. The agent has the prebuilt toolset `agent_toolset_20260401`, and because the job includes looking up a library error online, both web tools have been enabled. Each stage of the job maps to one built-in tool.

| Stage | Tool | Why it fits |
|---|---|---|
| List the project's notebooks | `glob` | It does fast file pattern matching using glob patterns. |
| Find where the error text appears in the logs | `grep` | It searches text using regex patterns. |
| Open the failing notebook | `read` | It reads local files, Jupyter notebooks included. |
| View a screenshot and a PDF specification | `read` | Images and PDFs are supported alongside text. |
| Look for pages discussing the error | `web_search` | It searches the web for information. |
| Read the most relevant page | `web_fetch` | It fetches content from a URL. |
| Swap a wrong column name in a helper script | `edit` | It performs string replacement in a file. |
| Rerun the script | `bash` | It executes bash commands in a shell session. |
| Save a summary | `write` | It writes a file to the local filesystem. |

Three pairs in the table are worth separating. `glob` matches files and `grep` matches text. `edit` replaces a string, whereas `write` writes a file. `web_search` finds pages and `web_fetch` reads a URL.

Had the team supplied the address of the library's page in the request, there would have been nothing to find, and `web_fetch` alone would have covered the web portion of the job.